Documents you keep questioning, like a set of contracts or an export of support tickets, can be handled by Claude Code Projects without any repository. You upload them to the project, ask each new question as it arises, and a thread produces the write-up as a file. In this public beta for Pro, Max, Ultra, Team, and Enterprise plans, those files are delivered to the project's **Context** tab.